**Cheat sheet request: how is an exact version written for each ecosystem in a Managed Agents environment?**

Claude Managed Agents (beta) lets you pin specific versions in a cloud environment's `packages` field, the field that installs software before the agent uses the sandbox. The separator changes with the package manager, as this Python `config` value shows:

```python
config = {
    "type": "cloud",
    "packages": {
        "apt": ["graphviz"],
        "cargo": ["hyperfine@1.18.0"],
        "gem": ["rails:7.1.0"],
        "go": ["golang.org/x/tools/cmd/goimports@latest"],
        "npm": ["express@4.18.0"],
        "pip": ["sqlalchemy==2.0.30"],
    },
    "networking": {"type": "limited", "allow_package_managers": True},
}
```

In these entries, `pip` pins with `==`, `npm` and `cargo` pin with `@`, and `gem` pins with a colon. The `go` entry is a module path ending in `@latest`, and the `apt` entry is a plain package name.